**Getting a comparable value behind a Security posture control**

*The `current_value` in Security posture results is just display text. How do I tie a control to the real setting through the Compliance API? Is it one control per setting?*

Use `setting_name`. It holds the `name` of the entry in the organization's effective settings that the control reads, so look it up in the effective settings of that same organization and compare values there.

The mapping is not one-to-one, and your code has three cases to handle. First, `setting_name` is `null` when the control reads no such entry, as with `oauth_conditional_access`. Second, a lookup with a non-null name can still find nothing. Third, two controls can share one `setting_name`, so it can't serve as a unique key for controls; the `id` field identifies them.